**Telling an API approval from an automatic one**

A member's spend limit increase request can be granted by an explicit API call or automatically under the organization's auto-approval setting, and the `resolution` field differs between the two. Automatic approvals have type `auto_approval`. A request granted with the Claude API's Approve Spend Limit Increase Request endpoint comes back with:

```json
"resolution": {
  "type": "decision"
}
```

Admin actions in claude.ai and actions by Anthropic share that `decision` type.